**Which model ID to send when counting tokens on a cloud platform**

Moving a Claude token-counting request from one cloud platform to another can mean editing the `model` value. In Anthropic's curl examples for the beta `count_tokens` method, Microsoft Foundry, Google Cloud (Anthropic managed) and Claude Platform on AWS all take the plain ID `claude-opus-5-5`. Of these four platforms, Amazon Bedrock is the one whose ID gains a prefix, so a Bedrock body reads like this:

```json
{
  "messages": [{"content": "Hello, world", "role": "user"}],
  "model": "anthropic.claude-opus-5-5"
}
```

Running on AWS does not by itself call for the `anthropic.` prefix, since the Claude Platform on AWS example omits it.